As a benchmark for Claude-based support ticket routing, multilingual handling compares routing accuracy from one language to another. You measure how accurately tickets are routed in each language your customers write in, then check how far the non-primary languages fall behind. An accuracy drop of no more than 5–10 percent for those non-primary languages is the target.